For months, Yasmin's C# job posted a chat message whenever a scanned plugin came back with the reason "credential-exposure". After a mid-December update the messages stopped. No exception was thrown and the logs look clean, so she first assumed that nothing had been flagged.

The silence comes from the plugin field `content_scan.reason`. In Anthropic C# SDK 13.21.0 (2026-12-14), the release that added support for plugins outside beta, the field became an enum, a fixed set of named values. Its values changed from kebab-case, with hyphens, to snake_case, with underscores: `credential-exposure` became `credential_exposure`.

Code that compares the old strings stops matching, with no error to reveal it. Yasmin searches her project for every comparison on `content_scan.reason` and replaces each hyphenated value with its snake_case form.